**Why "how many parts" may not get a single number**

Until it is settled which ERP items belong to a plant, Claude for Manufacturing withholds a one-figure answer to "how many parts". The user is told *scope not set*, listed as a gap, and is asked "Which of these items are your plant's parts?" alongside a preview of what a filter would match, for example "10 of 515 items start `PN-`". No filter is chosen without the user knowing. Once set, the subsidiary, locations and parts in the profile's `### ERP scope` govern each ERP pull made by data-consolidate.